**Building a finance bot in Python on Claude Managed Agents. What call creates an agent with skills already on it?**

Call `client.beta.agents.create` and pass `skills` as a list of dictionaries, next to `name`, `model` and `system`. A skill is a reusable, on-demand package of workflows and context. This Python SDK example gives a `claude-opus-5-6` agent Anthropic's pre-built spreadsheet skill and one custom skill:

```python
agent = client.beta.agents.create(
    name="Financial Agent",
    model="claude-opus-5-6",
    system="You are a financial analysis agent.",
    skills=[
        {"type": "anthropic", "skill_id": "xlsx"},
        {"type": "custom", "skill_id": "skill_abc123", "version": "latest"},
    ]
)
```

The first dictionary names the Anthropic skill `xlsx`. The second points to a skill created through the Skills API, so replace `skill_abc123` with your own skill's ID. The method lives under `client.beta`, and agent creation uses the `managed-agents-2026-04-01` beta.